# How to manage background and unattended work in Claude Code 2.1.319

Version 2.1.319 of Claude Code added four features that affect work running while you do something else.

## 1. Let long MCP calls move to the background

An MCP server supplies tools to Claude Code, and it can run a tool call as a task. In the terminal, 2.1.319 added support for these MCP tasks: Claude Code sends the task to the background right away and tells Claude the result once it finishes. If you prefer that Claude Code wait for the task inside its tool call, use the `CLAUDE_CODE_DISABLE_MCP_TASK_BACKGROUND` environment variable.

## 2. Keep a turn from stalling on a permission prompt

Turn on the `permissions.denyInsteadOfPrompting` setting. Any tool call that would otherwise wait for your answer to a permission prompt is denied, and the turn carries on. This holds in terminal sessions, in subagents and in teammates.

## 3. Return to a finished subagent

Run the command below and look for the row labeled "Earlier in this session":

```
/tasks
```

That row lists subagents that have finished. You can reopen one and send it a message, even after it has left the list or after you restart.

## 4. Read the `/loop` confirmation in a cloud session

When you set up `/loop` in a cloud session, the confirmation now carries a note that a timer stops with its container. The same confirmation offers a loop that survives, so check it before relying on the timer.